**I've been using Claude for ages and have lost track of which conversations I've shared. Do I have to open every chat one by one to check?**

No, Claude keeps a log of your shared chats in one place. Go to Settings > Privacy and look for the Your data section. Next to Shared chats you'll find a "Manage" button; click it to open the log. From there you can review what you've shared without digging through your whole chat history looking for conversations that have links.